**Q: I keep seeing "Claude Science" mentioned. That's a new Claude model trained for research, right?**

It is not a new model. Claude Science is an Anthropic product, currently in public beta, that runs on the Claude models already included in your plan. What it adds is a set of scientific skills and tools, along with connections to databases and computing resources, so that you can run full analyses with Claude. Anthropic presents it as "your research partner for rigorous science" and says that it runs analyses, searches databases, and traces every step of a project from data wrangling to publication.